An empty `{}` for Cyber Verification Program tiers in the Claude API's list of user profiles means only that the response does not report tiers; it is no sign that they are inactive. A response never gives a partial set: it has either every tier or none. Retrieving the individual profile, with no user-profiles beta header, normally returns a key for each tier, including tiers that do not apply to the profile. The field that behaves this way is `programs.cyber.tiers`.